**How many tools can be connected when talking to Claude by voice?**

One tool on the Free plan, and more than one on paid plans. The allowance comes from the subscription plan and does not change when a person speaks instead of types. A Free user who wants spoken access to both Gmail and Slack is therefore limited to connecting one of them, while a paid user can connect both. Connected tools behave the same in text chat and in Claude voice mode, the beta feature for two-way spoken conversations.